A contract-review startup sends entire deal rooms to Claude in a single request and shows tool arguments in its interface as they are generated. Its engineer wants to know whether such large prompts and incremental output change how Anthropic classifies the requests for data retention.

The classification stays the same. On Claude Platform, three building blocks qualify for both zero data retention (ZDR) and HIPAA readiness: the core Messages API at `/v1/messages`, fine-grained tool streaming, and the 1M token context window. ZDR eligibility here covers both variants, Legacy ZDR and Enterprise Frontier Safeguards ZDR (EFS ZDR, which is in beta).

All three run through `/v1/messages`. Other features added to the same request, such as the code execution tool, carry their own eligibility and need a separate check.